**Keeping readers from mistaking old files for this morning's data**

So that nobody assumes they are looking at this morning's numbers, data read from a file in place of a system that could have been live should be labelled as export-sourced, with the system named. Timestamps and covered windows for each input belong at the start of the output, since stale exports that go unnoticed for weeks are the ordinary case rather than the exotic one. Anthropic's Claude for Manufacturing plugin gives its export-reading skills these instructions in the shared guidance "Absent is not zero, and stale is not current."